**Debugging diary: a day with cited extraction on the Claude Messages API**

**Morning.** Test document "My Document": "The grass is green. The sky is blue." Citations are enabled and the model is `claude-opus-5-6`. My system prompt said "Return only a JSON object, no other text." The request succeeded and no citations came with it. This is a known risk: the API accepts JSON-only instructions in system or user prompts, but the response might carry few citations or none. I replaced it with a request for one cited "field: value" line per field.

**Midday.** Citations appeared, and my parser found no values. It treated each text block as a line. The actual blocks were:

| Block text | Citation |
| --- | --- |
| `"grass_color: "` | none |
| `"green"` | `char_location`, 0 to 20, `cited_text` "The grass is green. " |
| `"\nsky_color: "` | none |
| `"blue"` | `char_location`, 20 to 36, `cited_text` "The sky is blue." |

Both citations had `document_index` 0 and `document_title` "My Document". Four blocks make two lines. The labels contain the colons, and the values hold the citations.

**Afternoon.** I rewrote the parser to append block text in order to a current line and to begin a new line at every newline character. A block's `citations` now go to each line containing some of its text. That also handles the case where one cited block is a complete line and not just a value.

**Late.** Reviewing the field step turned up two more fixes. Splitting on every colon would break a value like "09:30", so I split at the first colon and trim spaces from name and value. A closing remark such as "Note: both found" would have become a field, so names I didn't request are skipped, along with lines that have no colon.